Marisol teaches high school chemistry and writes small programs on weekends. She wants to build a script that turns her messy lab notes into practice questions, purely for fun and for her own use. She has no business, no employer behind the project and no plan to sell anything, so she wonders whether Anthropic's developer access is reserved for companies.

It is not. The Claude API, the interface that lets a program call Claude from code, is open to individuals and hobbyists, and Marisol is welcome to use it for her weekend script.

One condition comes with that welcome. Her use of the Claude API is subject to Anthropic's Commercial Terms of Service, even though the project is a hobby. Those are the terms Marisol should read before she starts writing code.